"Do we have to move everything to the beta client?" asks a new hire on a comic-book cataloguing app. The roadmap has Claude reading cover photos, pointing to the passages that it draws on, working from lookup hits that the app supplies, and taking fresh operator instructions partway through a chat. The team also wants access to HTTP headers.

On the Claude API these needs correspond to vision, citations, search results, mid-conversation system messages, and request and response headers. In the C# SDK all of them are non-beta. The app keeps calling `client.Messages.*` and keeps its current imports:

```csharp
using Anthropic;
using Anthropic.Models.Messages;
```

The other path, `client.Beta.Messages.*` with types from `Anthropic.Models.Beta.Messages`, serves beta features such as context editing, task budgets and the advisor tool. Since both namespaces define `MessageCreateParams`, the cataloguing app should use the one from `Anthropic.Models.Messages`.